**Comparison: Drug and Device Paths for Serious Adverse Event Reporting**

`FDA-Clinical-Protocol-Template.md`, the NIH/FDA template in the clinical-trial-protocol skill of Anthropic's anthropics/healthcare GitHub repository, offers two alternative example texts in Section 8.3.6, Serious Adverse Event Reporting. One suits drug or biologic protocols and the other suits device protocols. Both are guides to customize as needed.

| | Drug or biologic | Device |
|---|---|---|
| Event reported | Serious adverse event (SAE) | Unanticipated adverse device effect, which could be considered an SAE |
| Investigator reports to | Sponsor | Sponsor and reviewing Institutional Review Board (IRB) |
| Investigator deadline | Immediately | As soon as possible, at most 10 working days after first learning of the effect |
| Investigator rule | 21 CFR 312.64(b) | 21 CFR 812.150(a)(1), for Investigational Device Exemption (IDE) studies |

The drug or biologic text states how long follow-up lasts. SAEs are followed until satisfactory resolution, or until the site investigator deems the event chronic or the participant is stable. The Data Coordinating Center or the sponsor may request other supporting documentation, which should be provided as soon as possible.

On the device side, 21 CFR 812.150(b)(1) covers a sponsor who evaluates an unanticipated adverse device effect under 812.46(b). That sponsor reports the results to FDA, all reviewing IRBs and participating investigators within 10 working days after it first receives notice of the effect, and later submits any additional reports on the effect that FDA requests.

Neither path is a full account of sponsor duties. Sections 8.3.5 and 8.3.6 address what investigators must report. The template says that sponsors have additional regulatory responsibilities that it does not describe, and that these should be incorporated into relevant standard operating procedures.